Brian Impact Foundation, a nonprofit that supports social innovators through fellowships, reviewed over 20,000 fellowship candidates in a single year with Claude, according to Anthropic's case study. That was one hundred times more candidates than in the previous year, when the figure was 200. The case study says this let the team consider a much larger pool of innovators.